**Q: Which Claude Tag API endpoints create and delete a Slack workspace? One of ours is owned by the org but has no record yet.**

There is no dedicated call for either. In the Claude Tag API (beta, Claude Enterprise only), a workspace that you own but that isn't set up, meaning Claude Tag has no settings record for it, gets set up by one of two events:

* Claude is used in the workspace for the first time.
* You send your first Set Up Slack Channel request for a channel in that workspace.

From code, then, the route is to set up one of the workspace's channels, and the workspace's record comes along with it. No other endpoint sets up a workspace. As for deletion, no endpoint in the API removes a workspace.